Planning an integration, mapping fields, writing SQL, authoring Handlebars expressions, checking a config and diagnosing a broken flow are six tasks on the Celigo platform that each have their own slash command in Claude's marketplace plugin for Celigo. The matching commands are `/celigo-plan-integration`, `/celigo-mapping`, `/celigo-sql`, `/celigo-handlebars`, `/celigo-review-config` and `/celigo-troubleshoot`. All six names share the `celigo-` prefix of the Celigo plugin.